**A metric that no single row can hold**

Inter-rep consistency, meaning agreement between repeated runs, has no per-row value, and the same goes for anything else calculated across an eval's cases. Such numbers still need recording when they shape a recommendation about a Claude-powered app, and describing them in words is not enough. During `/claude-api hillclimb`, they are laid out as a table with a value for each variant, which the full report viewer displays. That table belongs in `metrics.md`.